**How Warp arrived at self-improving agents: the sequence of events**

Michael Segner's article of August 26, 2026 on claude.com recounts how Warp, the AI-powered terminal and agentic development environment built on the Claude Platform, came to turn stateless user feedback into a self-improvement loop. The article gives the stages in order, without dates.

**Stage 1: complaints.** Warp had an internal code review agent, and engineers said that it made unhelpful comments and produced low-quality output. The case illustrated a general hazard: a first-pass prompt that gets 80% of a task correct can still be noisy and annoying for the user.

**Stage 2: stopgaps.** The team rewrote the prompt by hand in response to the review failures it observed. Output became more usable, but the method didn't scale. Improving context files like AGENTS.md also helped, yet it was far from a complete fix.

**Stage 3: diagnosis.** Warp concluded that the real issue lay in what happens to feedback. Whatever an agent's purpose, feedback given to it typically disappears when the session ends, which removes critical context from the agentic loop.

**Stage 4: a new framework.** The team built its solution on Agent Skills, so that feedback compounds over time and keeps refining agent output. A skill is a file-based encoding of knowledge that keeps instructions out of the raw prompt. The architecture that evolved has two skills with human feedback in between: an inner (base) skill and an outer (improver) skill. Functional domain knowledge and instructions live in the base skill. When a pull request (PR) is opened, for instance, Warp's code agent runs with that base skill and context to produce its review.